**Using the installed Claude Code version during a Remote Control connection**

An in-place restart is not available in Claude Code as long as Remote Control stays connected. If the goal is to run the version that is installed on the machine, do it manually by quitting, starting Claude Code anew, and then entering `/resume`. Claude Code gives these same instructions itself when it blocks the restart, in the error that begins `Can't restart while Remote Control is connected`.